When an extraction model corrects a note's wrong drug indication, supplies a normal range or infers a diagnosis from findings, it is drawing on its own clinical knowledge instead of the note. Anthropic's clinical-note-extract skill reports that this occurs even after the instruction "extract only what the note says". Its Rule 3, "extract, don't know", is aimed at the behavior, which `failure-modes.md` lists as failure mode 4, parametric-knowledge leakage.